The four `thinking.display` values of the Claude Messages API, which set the text held in thinking blocks, split evenly on beta headers:

| Value | Beta header |
| --- | --- |
| `"summarized"` | None |
| `"omitted"` | None |
| `"updates"` | `thinking-display-updates-2026-08-18` |
| `"titles"` | `thinking-display-titles-2026-12-01` |

All four are subject to one restriction. Pairing `display` with `thinking` type `"disabled"` or `"between_tools"` returns a 400 error.